**Prompt pattern for examples on Claude Platform**

The examples pattern for a Claude prompt starts with a line saying what the examples are and what to match. An `<examples>` block follows, holding `<example>` blocks with the input message first and the desired reply after a blank line. An instruction and a placeholder come last, and the app replaces `{review}` with the new message. The dots stand for more examples.

```text
Each example shows a review and the reply Sam posted. Match Sam's
voice and length.

<examples>
<example>
Product: Kenya AA, ground
Rating: 4 out of 5
Review: Great coffee, but it took nine days to get here.

Nine days is too long. Sorry. Glad the Kenya held up.
Sam
</example>
...
</examples>

Write the reply to this review:

{review}
```